The `event_deltas` check on a Claude Managed Agents (beta) stream request rejects two kinds of input with a 400. The first is an unsupported value: the parameter selects event types for live previews (early signals sent before an event is finished), and it accepts only `agent.message` and `agent.thinking`. The second is an oversized list, meaning more than 100 values on one request. This Python SDK call passes both tests:

```python
stream = client.beta.sessions.events.stream(
    session_id=session.id,
    event_deltas=["agent.message", "agent.thinking"],
)
```